An hour before a demo, a contractor for a catering company has a Claude approval service running on her workstation. Her plan is to start ngrok and send the generated address to the client's administrator.

For Inference hooks, where Anthropic calls a Claude Enterprise organization's HTTPS server to get allow or deny verdicts, that plan fails regardless of how good her code is. Reverse-tunnel hosts, meaning ngrok and similar tunnel services, are not supported as endpoints, since Anthropic's network policy blocks them. Switching to a different tunnel provider is not a way around it.

She should deploy the AI security server on a domain she or the client controls. A TLS-terminating reverse proxy on her own publicly routable host can expose the process at an `https://` URL on port 443, and the administrator can then set that URL as the endpoint.